A new agent version exists after the update, but further changes are needed to use it, the same ones made when a model is retired. That was the final step for Claude Managed Agents users keeping an agent on Claude Opus 4.8 after fast mode ended for it on November 30, 2026. The step before it was sending the agent's `model` object without `speed`, restating in it every setting that was still wanted.